**We run Claude on Vertex AI and Bedrock, where inline tool definitions aren't documented. Is any mid-conversation tool change beta listed for us?**

Yes. By-reference tool changes, under beta `mid-conversation-tool-changes-2026-07-01`, are documented for both Google Cloud Vertex AI and Claude in Amazon Bedrock (`bedrock-mantle`). They are also documented for the Claude API, Claude Platform on AWS, Claude Models on Google Cloud (Anthropic managed) and Microsoft Foundry, making six platforms in all. That is wider than `inline-tools-2026-09-15`, the beta for defining a tool inside a message, which covers only those last four. Keep the two betas separate when planning: having by-reference changes on a platform doesn't mean that defining a tool inside a message is documented there.